**Disabling plugins and skills for a whole Claude organization**

To stop everyone in a Team or Enterprise organization from using plugins and skills, an Owner needs a single switch. Its location depends on the layout of Organization settings. If a Plugins & skills or Skills page is listed, the switch is on that page's Policy tab. If neither is listed, it is on the Policy page in the Library group. Re-enabling uses that same switch. Members' edits to synced plugins and skills saved by Claude Desktop can be lost when the switch goes off, even though the items download again later.